Oskar, a mechanical engineering student, studies thermodynamics three ways: grinding through problems, reviewing concepts, and cramming before tests. He gives his AI assistant the same vague "help me with this" each time, though the three tasks call for different help.

Study protocols solve this. In Claude Academy's AI Fluency for Students course, they are specific approaches for different learning needs, given to an AI learning partner such as Claude or another assistant. The course's examples match Oskar's three modes:

- Problem-solving: "Guide me with hints and questions, don't solve it for me"
- Concept review: "Test my understanding with progressively harder questions"
- Exam prep: "Quiz me and explain why wrong answers are wrong (and why correct answers are correct)"

Oskar adds these while configuring his learning partner and uses the one that suits the evening's work.